# What the inventory-planner skill needs before it calculates

The inventory-planner skill belongs to Anthropic's Small Business plugin, published as `small-business` in the GitHub repository anthropics/knowledge-work-plugins. One of its reference files, `data_sources.md`, describes where sales and stock data come from (Shopify, Square, NetSuite or CSV files) and what that data has to contain before the inventory math is trustworthy. Its general rule is that a missing required field is asked for once and the answer is remembered.

Three fields carry the core calculation. The SKU or item ID is needed for everything, and the skill cannot proceed for an item that has none. Units sold by date give velocity, the rate at which an item sells; without them there is no velocity and no stockout date, so the item is flagged. Stock on hand gives days of cover, meaning how long current stock will last. An item with no stock figure is also flagged, since velocity alone cannot tell when it runs out.

Two further fields shape the ordering decision. Lead time shows whether there is still time to order, and the skill asks for it once per vendor. Units on order prevent double-ordering, and the skill singles this field out as worth chasing because its absence causes real over-buying.

The remaining gaps have fallbacks. A missing item name is replaced by the SKU, with a statement that the name is missing. A missing unit cost means the item is reported in units only, with the reason given. An item with no vendor is grouped as "vendor unknown" and the owner is asked. Without a pack size or MOQ (minimum order quantity), quantities are rounded to whole units and a note says it was not applied. Unit price is optional, though useful for overstock cash and margin context.